An owner working in claude.ai may tell a developer, "I created a tag called `team`." The developer will find that item in the Admin API under a different term. It is the reporting category, and a code like `research` placed under it is the value. Category plus value form the label that Claude Enterprise's beta calls a project tag, while the category alone, which claude.ai calls a tag, is a project tag key in the API.